Newly promoted from support into product, Malik keeps being told that the plan has shifted again. He wants to know what usually causes a team to redraw its plan, so that he can see the next shift coming.

The roadmap-update skill in Anthropic's product-management plugin lists six common triggers for a roadmap change:

- A new strategic priority from leadership
- Customer feedback or research that changes priorities
- A technical discovery that changes estimates
- A dependency slip from another team, meaning work the roadmap relies on arrives late
- A resource change, in which the team grows or shrinks or a key person leaves
- A competitive move that requires a response

Malik can match each shift against the list. When a senior engineer resigns, that is a resource change. When the data team delivers late, that is a dependency slip.